**Both are set: I built my `EnvironmentWorker` with an `environment_key`, and the container also exports a different `ANTHROPIC_ENVIRONMENT_KEY`. Which one does `handle_item()` use?**

The worker's own `environment_key` wins. When you pass no key to `handle_item()`, the method looks at the key the `EnvironmentWorker` was given, and turns to the `ANTHROPIC_ENVIRONMENT_KEY` variable only after that. If you meant the container's variable to take effect, the constructor value is overriding it.

This applies to self-hosted Claude Managed Agents environments, where `handle_item()` services a single work item that was claimed beforehand. It also takes care of one check for you: a work item that isn't session work is ignored and force-stopped by the method itself, so your calling code needs no filter for those items.